Network rules for Anthropic Sandbox Runtime (srt) sit in a `network` object with keys such as `allowedDomains`, `deniedDomains`, `allowUnixSockets` and `allowLocalBinding`. File rules go in `filesystem`, under `denyRead`, `allowRead`, `allowWrite` and `denyWrite`. `ignoreViolations` maps command patterns like `*` or `git push` to path lists, for instance `"git push": ["/usr/bin/nc"]`. Beside these stand the top-level booleans `enableWeakerNestedSandbox`, `allowNestedUserNamespaces`, `enableWeakerNetworkIsolation` and `allowAppleEvents`. That layout, with each of those four booleans set to false, is the complete configuration example in the srt README.